# Review of a draft Claude Tag cleanup runbook

The draft below covers Claude Tag, which runs Claude in Slack and stores session data on Anthropic's side.

```
1. To wipe a thread's history, send @Claude !restart.
2. To delete all workspace data, turn Claude Tag off.
3. Start self-hosted runners with --remove-session-state so nothing is left on them.
4. Enable the session retention period; running work will warn us before it stops.
```

**Line 1 is wrong.** `@Claude !restart` archives the thread's session, and an archived session keeps its whole transcript. Deleting a thread's first message also archives, as does Claude's replacement of a channel-level session after about an hour of quiet or about a day of age. Deletion comes from removing the channel's or workspace's data, from a retention period for sessions, or from the Compliance API.

**Line 2 is wrong.** Turning Claude Tag off deletes nothing on its own, and neither does a lapsed plan or disuse; only a retention period for sessions would delete anything in those states. Change the step to disconnecting the workspace or uninstalling the app. Add a warning that an uninstall on Slack Enterprise Grid doesn't always delete the data.

**Line 3 overstates the flag.** With `--remove-session-state`, a runner deletes most of a session's files when the session ends. It keeps the copy of Claude's memory and the repository clones it reuses. Add a manual step for those.

**Line 4 assumes a notice.** When **Retention period for Claude Tag sessions** (Enterprise plan) deletes a session that was following another channel, subscribed to a pull request, or watching a published page, that activity can end with no notice at all.